A user who wants Claude to draw on what was said in a meeting, what was decided, or which action items came out of it can connect Tana, a product in the Claude marketplace. The connection makes four things from Tana available as context: action items, typed documents, decisions and meeting transcripts. Tana's listing states that this material can be used in any conversation with Claude.